**Q: I administer Claude Code for my company. I assumed that in 2.1.339 Remote Control switches itself on by default without asking anyone. True?**

That's mistaken. Claude Code 2.1.339 changed Remote Control to ask in the terminal before it turns on by default. As an admin, you can still turn it on yourself with `remoteControlAtStartup`, set in MDM or in `managed-settings.json`.

The release also changed how the `disableRemoteControl` setting is read, so Remote Control may now be off in some setups. To get it back where it's off, remove this from your settings files:

```
disableRemoteControl: true
```